**Q: We run self-hosted Claude Managed Agents 0.16.0 on Kubernetes with `egress.mode` set to `closed`, and our nodes use NodeLocal DNSCache. I figured `closed` means there's nothing to check before 0.20.0. Is that right?**

No, this is a setup that does need checking. When you upgrade from 0.16.0 or earlier with `egress.mode` set to `closed` or `gateway`, sandboxes refuse to start if either of two routes is open. One is access to the internet over IPv6. The other is access to node-level DNS, and NodeLocal DNSCache is an example of it.

Run the startup checks yourself, see what sandboxes can reach, and close every open route you find.